# Where Claude Desktop's SSH programs live on a host

An SSH remote session in Claude Desktop depends on two programs that run on the host: the remote server and the Claude Code engine. They can sit in either of two places, and the managed key `sshHostProgramsPreinstalled` decides which place Claude Desktop uses.

**The home directory.** Before the key is turned on, Claude Desktop supplies the programs itself. It puts its copies in the SSH user's home directory, in `~/.claude/remote/srv/` and `~/.claude/remote/ccd-cli/`. The SSH user must be able to write to the home directory and run programs from it, so a `noexec` mount doesn't work in this arrangement.

**The system folder.** On a Linux host, an administrator can preinstall both programs in `/usr/libexec/claude-desktop-ssh` and deliver the key through device management. Several versions can be present there at once, because new programs are installed beside the old ones.

A host that moved from the first arrangement to the second can hold files in both places, and each place has its own cleanup rule.

| | System folder | Home directory |
|---|---|---|
| Who put the files there | The administrator | Claude Desktop |
| What is left over | Old versions | Copies from before the key was on, which Claude Desktop doesn't remove |
| When removal is allowed | Every device has updated, and nothing runs from the old files | Every connecting device has the key on, and no work runs from the copies |

The home-directory copies have one more rule: each SSH user removes their own, and they aren't to be deleted as root.